Thinking titles, the beta status lines that stream while Claude thinks, are available only on the Claude Messages API. Managed Agents does not offer them. On the Messages API, titles are requested through `thinking.display`, but an agent has no `thinking` field and therefore no display setting to change. A developer who builds on Managed Agents follows an agent's progress with session events instead.